**Q: Porting my agent from Python to the TypeScript Agent SDK. I used `isinstance` for the result. How do I spot it here, and where's the session ID?**

In the TypeScript Claude Agent SDK, check `message.type` while iterating `query()` with `for await`. The session ID is a direct field on the init system message, and the final result has type `"result"`.

```typescript
import { query } from "@anthropic-ai/claude-agent-sdk";

let sessionId: string | undefined;

try {
  for await (const message of query({
    prompt: "Find and fix the bug causing test failures in the auth module",
    options: { maxTurns: 30 }
  })) {
    if (message.type === "system" && message.subtype === "init") {
      sessionId = message.session_id;
    }
    if (message.type === "result") {
      console.log(`Cost: $${message.total_cost_usd.toFixed(4)}`);
    }
  }
} catch (error) {
  console.log(`Session ended with an error: ${error}`);
}
```

Keep `sessionId` to resume later. The try block catches the throw that follows an error result in a single-shot call.